An endpoint engineer at an insurance broker is asked to hand every employee a prepared project for claims work, and he needs to know which fields to write. In Claude Desktop on 3P, ready-made projects are entries in the managed-configuration key `managedProjects`.

```json
{
  "managedProjects": [
    {
      "id": "claims-review",
      "name": "Claims review",
      "description": "Drafts and summaries for claims.",
      "instructions": "Summarize each claim in five lines."
    }
  ]
}
```

All four attributes are strings, and two are required. `id` is an identifier of his choice, unique in the list and made of lowercase letters, digits and hyphens. A new ID makes a new project, so he should keep the ID stable when editing. `name` appears in the user's list of projects. The optional `description` is a short text that users see with the project, and the optional `instructions` are for Claude in that project.